**Which features in self-hosted Claude Managed Agents 0.20.0 would lock us in? We want a trial period with a way back to 0.18.0.**

Two of them. Dynamic workflows are on by default in 0.20.0, and once the first workflow run happens, the only way to roll back is to restore a backup, which loses everything written after it. Set `workflows.enabled` to `false` for the trial. It's a server setting, so it goes under `server.config` in the Kubernetes server values file or in `compose.config.yaml` on Docker Compose.

The other is `skills.store`, which keeps skills in a bucket. After your servers have run with it, 0.18.0 and earlier releases don't start on your database. Leave both features alone until you're sure that you'll keep 0.20.0.